**A colleague told me Maryland Community Compass has the actual zoning ordinance text for every county-level jurisdiction, not just summaries. True?**

Your colleague is right. Maryland Community Compass includes the full zoning ordinance text for all 24 county-level jurisdictions in Maryland. It also carries the full text for more than 100 municipalities that have independent planning authority. This material is part of the platform's Site Feasibility feature. Claude works with it through zoning tools on the platform's MCP server, which include `list_zoning_jurisdictions`, `list_zoning_sections`, `read_zoning_section`, `search_zoning_text`, and `lookup_zoning_and_context`. These tools are read-only, need no authentication, and must be called from a US-based network.